**Q: How do I make the Claude SDK's beta tool runner skip message threads entirely?**

Switch it off when you create the runner. Message threads, the Claude API beta (header `message-threads-2026-08-12`) that stores a conversation briefly on the server so later turns send only new messages, are the tool runner's default. Each SDK has its own opt-out:

- Python: `tool_runner(..., thread=False)`
- TypeScript: `toolRunner({ ..., thread: false })`
- C#: `ToolRunner(parameters, tools, thread: false)`
- Go: `BetaToolRunnerParams{DisableThread: true}`
- Java: `ToolRunnerCreateParams.builder().thread(false)`
- PHP: `toolRunner(..., thread: false)`
- Ruby: `tool_runner(..., thread: false)`

Go reverses the sense of the flag: you set `DisableThread` to `true`.